**Q: First time scripting Claude Managed Agents here! Events are coming out of `ant` as JSON lines. Which types should my loop care about, and when do I stop reading?**

Read one line at a time from the stream's file descriptor and switch on `jq -r .type`. Break on `session.status_idle` or `session.status_terminated`, print the text of `agent.message`, and print the message of `session.error` without leaving the loop. This needs `ant` (the Anthropic CLI) 2.14.1 or later and `jq`; sessions are a beta resource.

```sh
exec {stream}< <(ant beta:sessions:events stream --session-id "$SID" \
  --transform '{type,text:content.#(type=="text").text,err:error.message}' --format jsonl)
sleep 1
ant beta:sessions:events send --session-id "$SID" \
  --event '{type: user.message, content: [{type: text, text: "Summarize X"}]}' > /dev/null

while IFS= read -r -u "$stream" event; do
  case $(jq -r .type <<<"$event") in
    session.status_idle|session.status_terminated) break ;;
    session.error) printf '\n[Error: %s]\n' "$(jq -r '.err // "unknown"' <<<"$event")" ;;
    agent.message) jq -r '.text // empty' <<<"$event" ;;
  esac
done
exec {stream}<&-
```

The first idle event ends the loop, even one where the session is waiting on you.